Setting a reminder for some number of days ahead involves three jobs: finding out today's date, adding a duration to that date, and creating the reminder. The Python reminder project in the Claude Academy course "Claude with Amazon Bedrock" gives each job its own tool, meaning a function that Claude can ask the application to run. In the same order, the tools are named `get_current_datetime`, `add_duration_to_datetime` and `set_reminder`, and together they make up the project's full tool set.